A freelance developer is building a phone app that needs permission to act on a user's Zoom account. She knows that a server can keep a password-like credential hidden, but her app runs on other people's devices, and she wants to read up on how sign-in is supposed to work there.

The topic she needs is PKCE, short for Proof Key for Code Exchange and pronounced "pixy". It is a security extension to OAuth 2.0 for public clients, meaning apps that cannot securely store a client secret. The partner-built Zoom plugin for Claude, which helps with planning, building and debugging Zoom integrations, has a concept guide on it. The plugin lives in Anthropic's GitHub repository anthropics/knowledge-work-plugins, and the guide sits in its OAuth skill at `partner-built/zoom-plugin/skills/oauth/concepts/pkce.md`.